**Our self-hosted runner machines don't have the GitHub CLI installed. So Claude Code sessions there can't call `gh api`, can they?**

On Linux and macOS they can, by default, since Claude Code 2.1.326. Self-hosted runner sessions on those systems that have no `gh` get a built-in `gh api`. It works via Anthropic, which adds the session's GitHub sign-in if there is one. To turn the built-in off, use this option:

```
--use-anthropic-gh false
```

The change is described for Linux and macOS sessions that lack `gh`, so it concerns only runners where the CLI is missing.